The `status` field of a `UserProfileEfsProgram`, typed `UserProfileProgramStatus` in the Claude platform's User Profiles API, records Anthropic's decision on the entity a profile represents for Enterprise Frontier Safeguards. It is `pending` while the decision is awaited, `active` once Anthropic has approved the entity for the program, and `rejected` once Anthropic has declined the entity or removed it from the program. An `active` status does not mean that any one feature is approved; the needed feature must be read in `features`.